# Questions and answers: which result does knowledge-synthesis trust?

These questions concern the knowledge-synthesis skill in Anthropic's enterprise-search plugin, which instructs Claude on combining results from chat, email, documents and wikis into one answer.

**When the same information appears in several places, which version is preferred?**
The skill gives a ranked list. Completeness is first, so the version with the fullest context leads. Authority is second, with an official doc preferred to chat. Recency is third, and for evolving information the latest update wins.

**What counts as most authoritative?**
An official wiki or knowledge base holds the highest level because it is curated and maintained. Final versions of shared documents and email announcements both rank high.

**Where do meeting notes fall?**
They are rated moderate-high, since they may be incomplete.

**Are all chat messages rated alike?**
No. A thread's conclusion is moderate, being informal but real-time. A message from the middle of a thread is rated lower because it may not reflect the final position.

**How are drafts and task comments treated?**
Draft documents are low in authority because they are not finalized. Task comments have no fixed level. The skill calls them contextual, with their weight depending on who wrote the comment.

**What does Claude say when only weak evidence turns up?**
Old data, an informal source or conflicting signals mean low confidence. In the skill's example, Claude reports finding a chat reference to an API migration discussion from three months ago and says it could not find a formal decision document. It cautions that the information may be outdated and suggests checking with the team for current status.